**Q: When a command fails under srt's restricted token on Windows, I expect the library retries with the sandbox account's normal token. Or is there a setting for that?**

Neither exists. The Anthropic Sandbox Runtime (srt) library, on Windows (alpha), always passes `--write-restricted-token` to `srt-win exec`, and no setting runs a sandboxed command under the sandbox account's ordinary token. If the token cannot be created, or a command fails under it, the failure is reported and nothing retries under another token.

The `srt-win` helper itself still accepts a call without the flag. It refuses such a call, however, while a kept grant (a write grant left on an `allowWrite` root between sessions) exists, or when it cannot establish that none exists.